`TaskOutput` was a Claude Code tool that retrieved output from a background task. It was removed in Claude Code v2.1.277. Its replacement is an existing tool: Claude now opens the background task's output file with `Read`, the built-in tool for reading file contents. On v2.1.277 and later versions, `TaskOutput` is therefore not among the tools Claude can call.